Verifying a webhook, emptying the queue and servicing each item are the jobs of a TypeScript program that wakes a self-hosted Claude Managed Agents worker on demand. The last two run in a detached promise, because a session run outlives the delivery timeout. The poller stops on an empty queue and leaves stopping items to the handler. The three jobs map to these calls, in order:

```typescript
client.beta.webhooks.unwrap(body, { headers });

client.beta.environments.work.poller({ environmentId, environmentKey, blockMs: null, reclaimOlderThanMs: 2000, drain: true, autoStop: false });

client.beta.environments.work.worker({ workdir }).handleItem({ workId, environmentId, sessionId, environmentKey, workSecret: work.secret });
```